Split metadata has two effects to check before you publish it for an MCP tunnel in Claude Enterprise. The method edits the authorization server's and the MCP server's OAuth documents. First, `issuer` becomes the tunnel hostname of the authorization server's route, which matters to each other application that validates it. Second, every client that reads the documents gets tunnel hostnames, so clients on your own network, such as Claude Code on a member's computer, can't sign in. If you have those clients, set the **Tunnel OAuth configuration** connector setting instead.